Two numbers can disagree in an agent loop on the Claude API: the token count that the client computes and the budget that a model such as claude-opus-5 is tracking. The mismatch can arise when every follow-up request resends the whole conversation. Resent history is not what the model's figure reflects; it follows the tokens Claude has processed in the current agentic loop. That is how the countdown works in task budgets, a beta feature enabled with `task-budgets-2026-03-13`.